Characters per token is not a fixed number for Claude. A token is the smallest individual unit of a language model, and how many characters it represents depends on two things: the model and the language of the text. The figure of approximately 3.5 English characters, for example, describes only the earlier models that came before the newer tokenizer used by Claude 4.7 and later models and Claude Mythos Preview. For exact counts, use token counting with the model you plan to use.